**Do I have to handle meeting window resizes in both Zoom Layers modes?**

Only in one of them. In Immersive Mode of the Zoom Apps SDK Layers API, which takes over the entire meeting view, your app must move and resize participants and images whenever the Zoom meeting window is resized. Camera Mode, which overlays content on the user's own camera feed, is not affected by window resizing because it draws into a fixed `renderTarget`, the pixel area its coordinates refer to. The Zoom plugin's Layers API reference (anthropics/knowledge-work-plugins) marks window resize handling as immersive only for that reason.